The research-read component of Claude for Financial Advisors, a Claude Cowork plugin for financial professionals, searches one connected research platform. That platform is an asset manager's published research, with Capital Group as an example. The topics to search for are handed over by a skill, and research-read returns the findings on each topic as finished entries.